**We're migrating an older Claude prompt to a current model to save money. My manager expects savings to build steadily over many prompt revisions. Realistic?**

Set the expectation differently: the gains are front-loaded. In an eval-driven cost-reduction search for a Claude-powered app, the wins from prompt editing typically come in rounds 1-2, where a round means revising the prompt and scoring the variant on your eval. A long schedule of revisions is therefore a poor plan, and prompt work is capped at about 3-4 rounds per model.

The rounds 1-2 pattern describes the shape of results to anticipate, not a guarantee for your workload. Re-measure it on your own eval before reporting any savings figure to your manager.